# Decision guide: responding to an axt-verify exit status

`axt-verify` checks the Access Transparency transparency log, a beta feature that commits Access Transparency events to a signed, append-only log. `run` verifies events from the Activity Feed, while `events FILE` verifies events you already hold. A checkpoint is the log's signed statement of its contents, and an inclusion proof ties one event to it.

**Status `2`: fix your setup.** A flag is missing or malformed, `ANTHROPIC_COMPLIANCE_ACCESS_KEY` is unset, the state file is unreadable or belongs to another origin, or the API rejected the key with `401` or `403` before any checkpoint verified.

**Status `3`: run again.** The work did not complete. When `404` responses accompany it, ask whether Anthropic has recorded your first Access Transparency event. That event creates the log, so `404` is expected beforehand. If the feed has shown such an event for more than a few days and the endpoints still answer `404`, escalate, whether or not the event has a `transparency_log_leaf_index`.

**Status `1`: verification failed.** Causes include these:

| Area | Finding |
|---|---|
| Proof refused | `400`, `401` or `403` on the proof for an event the feed served |
| Wrong proof | It names a `leaf_index` other than the one requested |
| Missing proof | In `events FILE`, none arrives within the wait for an index already covered when the check began |
| Changed event | Leaf bytes or index differ from an earlier run's record, or the index vanished, inside the window |
| Stalled event | Pending 24 hours after first sight |
| Duplicate `id` | Two indices, or conflicting content at one, within a run or input file |

A `403` is therefore read by context. A key rejected before any checkpoint verifies is a configuration error, while a refused proof for a served event is a security finding to report to Anthropic.